A consultant belongs to two Claude Console organizations, her own and that of a client running a ski-resort concierge bot. Before her first terminal sign-in she wants to know how she will end up in the right place.

The first `ant auth login` under a profile of the `ant` CLI asks in the browser. Because she is in more than one organization, she selects the organization first and the workspace second. Someone with a single organization selects only the workspace.

If she already has the workspace ID, she can pass it and skip the workspace picker:

```bash
ant auth login --workspace-id wrkspc_01...
```

The choice matters because the issued token is scoped to that workspace. The CLI sees only the resources that belong to it, so anything kept in another workspace stays out of view under this sign-in.